`temperature` is one of three sampling parameters that can put Anthropic's text watermark at risk; `top_p` and `top_k` are the other two. The watermark is the mark that text from supported Claude models carries. On Claude Haiku 4.5, Claude Sonnet 4.5, Claude Sonnet 4.6, Claude Opus 4.5, Claude Opus 4.6, and Claude Opus 3 (model access on request), a Claude API request that gives `temperature` a value other than its default might get back text without the watermark. A non-default `top_p` or `top_k` has the same possible effect.